`status.type` on an agent moves from `pausing` to `paused` after a pause request to a self-hosted Claude Managed Agents server, usually inside 30 seconds. Rerun this Python check until it shows `paused`:

```python
client = Anthropic()

agent = client.beta.agents.retrieve("agent_local_011CYm1BLqPXpQRk5khsSXrs")
print(agent.to_dict().get("status"))
```

The server's console is a less direct signal for sessions: it can display them as **Idle** even while the agent carries the label **Pausing…** or **Paused**.